A security researcher, Oluwaseun, wants a model made for demanding cybersecurity research. He assumes that typing the right name into his request is the only step.

The Mythos values of the `model` parameter in the Claude Messages API cover this field, and two of them come with an access condition. `claude-mythos-5-2` is built for the most demanding cybersecurity and life sciences research and is available through verification programs. `claude-mythos-5-1` is for cybersecurity and biology research and is available through trusted access programs. A third value, `claude-mythos-5`, is also for cybersecurity and biology research. For `claude-mythos-5-2`, Oluwaseun's route to the model is a verification program; with that access, the name goes in the body of `POST /v1/messages`.

```json
{
  "model": "claude-mythos-5-2",
  "max_tokens": 1024,
  "messages": [{"role": "user", "content": "Summarize these findings."}]
}
```